**Keeping false positives low on code that only looks dangerous**

A line can seem risky on its own and still be safe once you see who calls it and which sanitizer handles its input. A reviewer that checks callers, sanitizers, and related files before reporting can drop such findings. In Claude Code, the security-guidance plugin does this in its commit and push review, which fires when Claude runs `git commit` or `git push` with its Bash tool. This agentic behavior depends on Python 3.10 or newer and the Claude Agent SDK. Lacking either, the review turns single-shot on first-party authentication and does not run on third-party providers.